**Q: I figured registry-browser re-downloads every registry each time I search. True?**

No. The registry-browser skill in the Legal Builder Hub plugin (Anthropic's anthropics/claude-for-legal repository) keeps a local copy of the registry index so that browsing is fast. That cache lives at:

```
references/registry-cache.json
```

The skill refreshes the cache under two conditions: when it is more than 7 days old, or when you request a refresh. If you suspect a watched registry has changed since the last fetch and the cache is still under a week old, asking for a refresh is the way to get a current index.